Code execution, the tool that has Claude run Bash commands and work with files in a sandboxed container, is a stable feature on four platforms: the Claude API, Claude Platform on AWS, Claude Models on Google Cloud (Anthropic managed) and Microsoft Foundry (hosted on Anthropic). One model has a shorter list. With Claude Mythos Preview, the tool is supported on the Claude API and Microsoft Foundry.